**Requests readable by an outsider, and the remedy**

An organization's requests through a Claude Enterprise MCP tunnel become readable to an intruder who obtains two things from its tunnel stack: the connect token and the private key of a certificate. Those two items let the intruder stand up a proxy that Anthropic treats as trusted. The remedy is to take the affected tunnel out of service and set up a new one, a procedure known as the response to a compromise.